**Q: Checking my reading of the Zoom plugin's Video SDK Token Contract Test Spec: the backend response needs more than the token itself, and it has to send the session name back too. Correct?**

That reading is correct. The spec, which belongs to the partner-built Zoom plugin in Anthropic's knowledge-work-plugins repository, marks three output fields as required:

| Field | Content |
| --- | --- |
| `token` | A short-lived Video SDK JWT (JSON Web Token) |
| `expiresAt` | An absolute expiration timestamp |
| `sessionName` | The join session identifier, echoed back |

A response that returns only `token` falls short of the contract. Note that `expiresAt` is an absolute timestamp rather than a duration, and that `sessionName` appears in the contract as both a required input and a required output.